**I ran two versions of a Pin ad against each other and I'm honestly not sure how to read the results. Does the Pinterest Ads Optimizer - Automations.app plugin only help set tests up, or can it help afterwards too?**

It helps at both ends. The skill you want is pinterest-ads-ab-test, one of the 12 read-only skills in Pinterest Ads Optimizer - Automations.app, a plugin in the Claude marketplace. Its listing says it can "Design or interpret a Pinterest Ads split test for creative, targeting or optimization." A split test compares variants against each other. Two versions of an ad make a creative test, so interpreting it falls within the skill's stated scope. The same skill designs or interprets tests of targeting or optimization.